**Code review: tracing setup for a Python service that calls Claude Managed Agents**

The change adds OpenTelemetry tracing with the Anthropic Python SDK. Imports are omitted.

```python
BETAS = ["managed-agents-2026-04-01"]

provider = TracerProvider(resource=Resource.create({"service.name": "otel-cookbook"}))
memory_exporter = InMemorySpanExporter()
provider.add_span_processor(SimpleSpanProcessor(memory_exporter))
if os.environ.get("OTEL_EXPORTER_OTLP_ENDPOINT"):
    provider.add_span_processor(BatchSpanProcessor(OTLPSpanExporter()))
trace.set_tracer_provider(provider)
client = anthropic.Anthropic()
```

**Two processors on one provider: approved.** The tracer provider creates spans and hands each one to its span processors, and the processors pass it on to exporters. Here the in-memory exporter collects spans for printing. The OTLP (OpenTelemetry Protocol) exporter is attached only when `OTEL_EXPORTER_OTLP_ENDPOINT` is set, and in that case the same spans also reach the backend. The Claude Cookbook tracing notebook of October 13, 2026 uses this arrangement.

**No key passed to the client: approved.** `anthropic.Anthropic()` locates Claude API credentials by itself, whether they come from the `ANTHROPIC_API_KEY` environment variable or from a profile that `ant auth login` created.

**The `BETAS` constant: correct value, one prerequisite.** `managed-agents-2026-04-01` is the beta header value for the Managed Agents calls. Confirm that you also have Managed Agents beta access, because tracing a session needs it.

**Coverage: note in the description.** Spans that explain where a slow or expensive request spent its time and tokens come from two places. This code collects the ones that the SDK emits inside the process. The Claude API emits a second set on Anthropic's side for the work inside each request, and these exporters will not see them.

**Stability: add a comment.** As of October 13, 2026, both the SDK spans and the API spans are in beta. Span names and attributes can change between versions, so anything that reads them deserves a recheck after an upgrade.